One bottleneck, with an owner and a baseline, is the result a team should reach after tracing its work from idea to production. The method relies on stage-by-stage data covering the last month to three months, which shows where the wait is longest. That stage needs an owner who is willing and has weekly time set aside. In Anthropic's December 17, 2026 article "The path to an AI-native SDLC," this is the second of three steps, titled "Find your bottleneck."